**How a subagent's report is reviewed**

Reviewing a subagent's last message after the fact was the earlier approach in Claude Code's auto mode, and version 2.1.271 replaced it. From that release, what a subagent sends back to its caller travels through a call made for that purpose, which the safety classifier reviews. Anthropic's changelog describes it as a "dedicated hand-back call".